**Full viewer and lite report compared: reading a pilot in `/claude-api build-eval`**

Both forms of `report.html` in the `/claude-api build-eval` workflow serve the same purpose during a pilot: they let the owner of a Claude-powered application read graded cases before approving the grading method. Both start from the same files. Pilot cases go into `.claude/hillclimb/<flow>/baseline/`, with rows in `results.jsonl` and one `traces/<id>_rep0.json` trace per case, and running the report builder on the flow directory yields the HTML file.

They differ in how a reviewer reaches the underlying material.

| Reviewer's need | Full viewer | Lite report |
|---|---|---|
| Read the exchange | Click into a case in the Transcripts tab | Follow the link from a per-case row to its trace file |
| See artifacts | Rendered in the Transcripts tab once the `attachments` slots are filled | Paths must be named in the handover message |

A case opened in the Transcripts tab displays the system prompt, each tool call with its result, and the model's response, with the grade and the judge model's reasoning beside them. The owner should click into every pilot case there. A lite-report reviewer should open two or three traces and read the exchange in those files.

Artifacts cover whatever a case consumes or produces as a file: input PDFs and images, generated HTML, SVG or plots, and anything the model wrote. For an app that draws SVG charts, the owner needs the charts themselves in view to assess a grade. Arrange that access first in either form of the report, because nobody can approve grading without having read what was graded.